`enforcement_actions` is an array on the Claude API's `UserProfile` object that lists the enforcement actions currently open on the profile. When no action is open, the array is empty. Under the `user-profiles-2026-09-04` beta header and earlier ones, the field is absent, and so is the related `enforcement_status` field.

```json
{ "enforcement_actions": [] }
```